**Q: I rewrote my prompt and it feels better, but how can I tell whether it really is?**

Anthropic's guide "Best practices for prompt engineering for 2026" says the only way to know is to test it, and it offers four quick checks:

- Does the output match your specific requirements?
- Did you get the result in one attempt, or did it take multiple iterations?
- Is the format consistent across multiple attempts?
- Are you avoiding common mistakes, such as over-engineering or using every technique at once?

To really hone the skill, the guide says, you need to measure the effectiveness of your prompts objectively. Anthropic's prompt engineering course at anthropic.skilljar.com covers that.